**The Stop hook in the cross-event example**

The Stop hook in the cross-event workflow example, from the advanced reference of plugin-dev's hook-development skill for Claude Code, verifies a test counter that hooks on earlier events kept in a temporary file. It reads `/tmp/test-count-$$`, treating a failed read as 0. When the count is 0, it blocks by sending a JSON decision to stderr and exiting with code 2.

```bash
#!/bin/bash
test_count=$(cat /tmp/test-count-$$ 2>/dev/null || echo "0")

if [ "$test_count" -eq 0 ]; then
  echo '{"decision": "block", "reason": "No tests were run"}' >&2
  exit 2
fi
```